**Q: `mount_path_conflict_error` keeps coming back no matter how often I retry my Managed Agents session on Bedrock. My path isn't identical to any existing mount, so where's the conflict?**

The paths don't have to match. In the beta Claude Managed Agents API on Amazon Bedrock, the error appears when the `mount_path` of an `s3_mount` or `s3_object` sits at, above, or under a mount that the sandbox already holds. One exception applies: an `s3_object` placed under storage kept for this session alone, such as AgentCore session storage, doesn't conflict.

Retrying cannot clear this error, and its `retry_status` is always `exhausted`. Create a new session with a different path, or change the sandbox.